# Reference: when each `applyFlagSettings()` key takes effect

`applyFlagSettings(settings)` is the TypeScript Agent SDK `Query` method that changes settings on a running session in streaming input mode. The keys don't all apply at the same moment, and some don't apply mid-session at all.

| Key | Timing |
| :- | :- |
| `model` | During the current turn |
| `effortLevel` | From the next model call, or on the next turn in some setups |
| `fastMode` | By the next turn, possibly sooner when turned off |
| `ultracode`, `permissions` rules, `permissions.additionalDirectories`, `hooks`, `skillOverrides`, `agent` | On the next turn |
| System prompt options | Never mid-session |

A `model` switch made while Claude is working doesn't cut off the response being generated, which finishes on the old model. The remainder of the turn uses the new model, beginning with the next call Claude Code makes. Subagents stay on their own model. Before Claude Code v2.1.212, such a switch waited for the next turn.

For `effortLevel`, the new level normally applies from Claude Code's next call to the model. The exception is a setup in which changing effort keeps the prompt cache, as on Claude Opus 5.5 with an API key or a Claude subscription. There the change should be expected on the next turn.

Switching `agent` brings along that agent's model override, hooks and system prompt, all on the next turn. One condition delays the prompt: in a session that reuses a recorded system prompt, the agent's system prompt applies once the session is compacted.

The system prompt options are resolved a single time, at startup. A call that passes them succeeds without changing anything, and a new session is required to use different values.